Three Slack channels at a veterinary clinic chain use the same appointment tools through Claude, and the developer wants the surgery channel alone to get a note about longer booking slots. She is about to add that note to the text that comes with the tools.

That edit would reach all three channels. In the Claude Tag API, a beta for Claude Enterprise organizations only, the tools form a Bundle: a named set of access, such as connectors and plugins, with optional instructions for Claude. A Bundle holds one instruction text, and each channel or workspace where it's attached shares that text. Those instructions are separate from the instructions that a channel or workspace has of its own. Guidance about the appointment tools in general belongs in the Bundle. The surgery note belongs in that channel's Claude Tag settings, which give instructions to one channel or workspace.